The schema-conforming JSON that Claude sends back reaches a Python program as text inside one of the response's content blocks, not as a ready dict. Two lines convert it, where `response` is the result of the call:

```python
text = next(block.text for block in response.content if block.type == "text")
data = json.loads(text)
```

The generator finds the earliest block whose `type` equals `"text"`, and `json.loads()` decodes its contents. This manual step belongs to structured outputs requests made with the Python SDK's `client.messages.create()` and a raw schema in `output_config={"format": {"type": "json_schema", "schema": {...}}}`.